**When the top 100 groups per bucket are not enough**

The legacy Claude Enterprise `usage_report` and `cost_report` endpoints keep only the top 100 groups in each time bucket, so a large organization can lose smaller groups from view. That limit is one signal to migrate. Others include needing to combine the requesting identity (`actor` or `actor_type`) with more dimensions, ranking by a metric across the whole range or sorting by time bucket, serving Claude Console organizations from the same code, and reporting by claude.ai project and project tag (given access to project tags). The beta Usage and Cost Analytics API handles all of these at `/analytics/usage` and `/analytics/cost`.